**Typing words at tool and network permission prompts**

Tool and network permission prompts in Claude Code started treating typed words as an answer in version 2.1.359 (January 5, 2027). Typing words other than "yes", such as "stop", and pressing Enter says No, and the typed words are placed in the message box. The change applied outside screen reader mode.